For the third time, an engineer on a farm-equipment troubleshooting assistant rewrites the trust policies on his IAM roles, and Anthropic still can't get into the bucket meant for Claude's safety data. The trust policies may be fine.

In customer-owned storage on Amazon S3, a feature of Enterprise Frontier Safeguards (EFS, in beta) on Claude Platform, Anthropic reaches the bucket by assuming IAM roles that the customer creates. The requests come from Anthropic's AWS account, `804820989669`, and Anthropic then works in Amazon S3 and AWS KMS as those roles. If the AWS organization has a resource control policy (RCP) that denies AWS STS actions to principals outside the organization, AWS refuses those assume-role requests whatever the trust policies say.

The fix lives in the RCP: the team that manages the organization's policies adds an exception for `804820989669` to the statement that denies outside principals.